**Q: I enabled our federation rule for two workspaces and now the token exchange fails. Which workspace is the token supposed to land in?**

You have to choose it. In Workload Identity Federation for the Claude API, every federated token is scoped to exactly one workspace. A federation rule (the resource that maps a provider's JWT to a service account) decides the candidates. When the rule is enabled for a single workspace, the token is scoped to that workspace. When it is enabled for several workspaces or for all of them, the exchange request must set `workspace_id` to one of those workspaces, or the exchange fails. Add `workspace_id` to your request.